**Why is my first structured outputs call on Claude Haiku 5.5 slower than the rest?**

*I just added a JSON schema to my Claude API requests. The very first call lagged, and then everything sped up. Did I do something wrong?*

Nothing is wrong. Structured outputs constrain Claude's response to your JSON schema, and on Claude Haiku 5.5 the Claude API does that by compiling the schema into a grammar. Compilation adds latency the first time you use a specific schema. The API then caches the compiled grammar, so later requests with that schema are much faster. The same compile-and-cache behavior holds for Claude Mythos Preview and every model with a version number of 5.5 or lower, such as Claude Fable 5.2.